**Connecting an organization's users with no consent screen**

An organization may want its people connected to a Claude connector without each of them passing through a consent screen. This behavior is known as auto-connect, and it depends on the developer of the underlying MCP (Model Context Protocol) server adding support for it. The flow the developer follows to offer auto-connect is Enterprise Managed Auth.